**Q: Most of my PHP calls to the Claude API are fine with the normal retry behavior, but one endpoint needs different settings. Do I have to build a second client object just for that?**

No second client is needed. The `requestOptions:` argument of the Claude API PHP SDK works in two places: on the `Client` constructor, and per request on `create()` and the other methods. Pass it on the one call that needs special handling:

```php
$message = $client->messages->create(
    model: 'claude-opus-5-6',
    maxTokens: 1024,
    messages: [['role' => 'user', 'content' => 'Hello']],
    requestOptions: ['maxRetries' => 1],
);
```

If the setting you want is a timeout, the `'timeout'` key alone does nothing, because the SDK doesn't enforce it. Pass a Guzzle client that has its own timeout as `'transporter'`. On `createStream()`, a per-request timeout uses `'streamingTransporter'` instead, since `'transporter'` is ignored there.